Download lines and the `Tab Context` footer both come from a `browser_state` block, yet the Claude API renders them under different rules in the browser use tool (`browser_toolset_20260801`). Download lines, one for each download entry in `state_changes`, appear on every kind of member result, including `zoom` and the tab-management members such as `list_tabs`. The footer, a summary of open tabs, is never rendered on a `zoom` result. When a result has both, its own text comes first, then a blank line, then the download lines in entry order, and the footer comes after them.